`prefix_mismatch_behavior: "drop_block"` is set under `block_binding` in the `thinking` field of a Claude Opus 5.6 request, together with the header `anthropic-beta: thinking-binding-controls-2026-08-01`. With it, a request that fails the prefix check (because `system`, `tools`, or messages before a returned thinking block changed) succeeds, but without the reasoning in the dropped blocks. Treat it as a stopgap, because dropping blocks can raise output tokens.